`IZoomVideoSDKVirtualAudioMic` is a virtual microphone for audio injection in the Zoom Video SDK for Linux, one of six Virtual Devices classes in the Zoom plugin's Linux API reference for Claude. `IZoomVideoSDKVirtualAudioSpeaker` is a virtual speaker for headless use. `IZoomVideoSDKVideoSource` and `IZoomVideoSDKShareSource` are the video and share sources for injection. `IZoomVideoSDKVideoSourcePreProcessor` does video preprocessing and `IZoomVideoSDKSharePreprocessor` does share preprocessing. Four of these types appear as pointer fields in the `ZoomVideoSDKSessionContext` structure:

```cpp
IZoomVideoSDKVideoSource* externalVideoSource;
IZoomVideoSDKVirtualAudioMic* virtualAudioMic;
IZoomVideoSDKVirtualAudioSpeaker* virtualAudioSpeaker;
IZoomVideoSDKVideoSourcePreProcessor* preProcessor;
```